Whether earlier tuning rounds remain valid becomes an open question the moment an eval's rubric is corrected mid-loop. A Claude-powered app that was hill-climbed against the old rubric may have been tuned to the wrong signal. Settling the question takes numbers: how far the scores shifted, and whether the previous best variant is still best with its lead over baseline intact. Those numbers come from a full re-grade under the new rubric, after which the decision to keep or discard the existing rounds is made together with the user.